**Q: My understanding is that Claude checks with me before it alters anything in TeamConnect when I use the Mitratech Legal plugin. Is that correct?**

That matches what the plugin's Claude marketplace listing says. In its words, "Claude asks for your approval before any tool that creates, changes or deletes a record in TeamConnect." All three kinds of action are covered: creating a record, changing one and deleting one. The listing also notes that most of the Mitratech Legal plugin's tools only read data, so the approval step concerns the smaller group of tools that write to or remove records in Mitratech TeamConnect.